A museum runs two agent sessions that draft exhibit labels, each in its own sandbox. The developer told them, "If saving `captions.md` fails because another session changed it, retry." The retry never fires, yet sentences occasionally vanish.

With Claude Managed Agents (beta) in a self-hosted sandbox, `captions.md` sits in a memory store, which Anthropic holds and the `EnvironmentWorker` syncs to disk on an interval. A sync conflict is never reported to the agent. Its `write` or `edit` call succeeds against the local copy and returns no error. If the file also changed remotely since the last sync, the next sync replaces the agent's change with the store's version, and the worker only logs a warning.

An instruction that waits for a failure therefore has nothing to react to. Recovery means having the agent re-read the file later and apply its change again if it is missing.